**The MCP host**

The host, in the Model Context Protocol (MCP) architecture of specification version `2026-07-28`, is the process that acts as container and coordinator. Its responsibilities are:

- creating and managing multiple client instances, each of which talks to a server
- controlling client connection permissions and lifecycle
- enforcing security policies and consent requirements
- handling user authorization decisions
- coordinating AI/LLM integration
- managing context aggregation across clients